# Annotated script: three Managed Agents sessions from one environment (Python)

The script below belongs to the Claude Managed Agents beta (header `managed-agents-2026-04-01`), which runs on the Claude API, Claude Platform on AWS, and Claude Models on Google Cloud (Anthropic managed). It assumes that `client` is a Python SDK client and that `agent` was created earlier.

```python
environment = client.beta.environments.create(      # (1)
    name="python-dev",                              # (2)
    config={
        "type": "cloud",
        "networking": {"type": "limited", "allow_package_managers": True},  # (3)
    },
)

sessions = [
    client.beta.sessions.create(
        agent=agent.id,
        environment_id=environment.id,              # (4)
    )
    for _ in range(3)                               # (5)
]
```

**(1)** Both calls sit under `client.beta` because the feature is a beta. This first call creates the environment, the description of the sandbox where the agent will run. It happens once, outside the loop.

**(2)** The `name` should be unique and should say what the environment is for, so that it stands out among others.

**(3)** `limited` networking restricts outbound traffic. With `allow_package_managers` switched on, the sandbox can contact the package registries and code hosts. Nothing else is reachable until its host is placed in an `allowed_hosts` list within the same `networking` object.

**(4)** A session names its environment by ID, and the ID is a plain string.

**(5)** All three sessions reference the same environment, which is allowed: there is no need to create one environment per session. What they share is configuration only. Each of the three gets a sandbox of its own, a fresh Linux container isolated from the other two.